**Q: We've used the ai-governance-legal plugin for a bit and some outputs don't quite sound like our team. How do I tune it without starting over?**

The cold-start-interview skill in the anthropics/claude-for-legal repository says your practice profile, the configuration holding your team's positions, gets better as you use the plugins. An output that feels off usually points to a position to tune, and the skill says the output will tell you which one. You can make the change in plain language. Say "update my playbook to prefer X" or "change my escalation threshold to Y", filling in your own preference, and the relevant skill writes the change. Editing the config file directly also works.